**Q: I've hired plenty of agencies, and my first questions are always cost and where they're based. I've heard Clutch profiles show both. Is that so for the Clutch listing in Claude?**

Yes, by the listing's account. Clutch's page in the Claude marketplace says that every provider profile includes pricing and location. It names five kinds of detail in total: client reviews, verified ratings, pricing, services offered, and location. A provider here is a B2B service company, such as an agency or consultant. The listing makes this claim about every profile on Clutch, so your two opening questions are among the details it says a profile covers, next to what past clients reported and which services the firm offers.